**Q: I'm checking the two container images for MCP tunnel release 3.0.0 in Claude Enterprise and want exact hashes along with the version tags. What should they be?**

The proxy image `tunnel-gateway`, version `v1.0.0`, has this digest:

```text
sha256:c146ff0fe686494319ef97252d598165e0ae04f75ab0be15b1639bb4db176593
```

The tunnel client image `tunnel-client`, version `v0.4.9`, has this one:

```text
sha256:c2c8d7e0b49f5cd892d76e9912d87a7c543d929425637d7d2fa7a57d1444f94b
```

Both hashes begin with the letter `c`, so take care not to swap them: the proxy's starts with `c146ff0f` and the client's starts with `c2c8d7e0`. On a Docker Compose deployment, the image digests in the deployment directory's `.env` file identify your release, and finding this pair there tells you it is 3.0.0. The `tunnel-gateway` digest also covers the setup component, since the proxy image runs it.